**Q: My lead asked how good `/code-review` really is on our codebase. I've also got a rules change drafted and no idea whether it helps. Is there a way to measure this in Claude Code rather than guess?**

Run `/eval-builder` at the Claude Code prompt:

```text
/eval-builder
```

It covers both of your questions. For your lead, it shows which of your repository's past bugs `/code-review` catches, so the answer comes from your own history of bugs. For your draft, it lets you test a change to `REVIEW.md` before you merge it. `REVIEW.md` is the file where you put the project rules that reviews should follow, which makes it the place your drafted change belongs.